**The `build-zoom-video-sdk-app` Skill and Its Place in the Zoom Plugin**

Anthropic's knowledge-work-plugins repository on GitHub includes a partner-built Zoom plugin, a Claude plugin for planning, building and debugging Zoom integrations. One of its skills, `build-zoom-video-sdk-app`, invoked as `/build-zoom-video-sdk-app`, is the reference for the Zoom Video SDK. It is meant to be used after a request has been routed to a custom-session workflow, where the user needs full control over the video experience rather than an actual Zoom meeting. The skill describes itself as background reference for fully custom video-session products powered by Zoom's infrastructure.

Its trigger phrases show the range of requests it covers. Several name the product or the build directly: "custom video", "video sdk", "native video sdk", "build video app" and "custom video ui". Others describe a kind of communication: "video session", "video chat", "video call" and "video conferencing". A third group points at audio-room products ("twitter spaces", "clubhouse alternative", "audio-only room"), and two name features ("screen sharing", "virtual background").

Two rules govern when the skill applies. If the boundary between Zoom's Meeting SDK and its Video SDK is still unclear for a project, the skill says to prefer the `plan-zoom-product` skill first. A second rule, which the skill labels a hard routing guardrail to be read first, tells Claude to route requests for custom real-time video app behavior to the Video SDK. That behavior includes joining by topic or session, custom rendering, and attaching or detaching video. The guardrail also tells Claude not to switch to REST meeting endpoints for Video SDK join flows.